Summaries of 12,000 old parish newsletters are ready, and a local history society's developer is writing the TypeScript that loads them into a search index. The first draft treats what the SDK returns as an ordinary array and loops over it with a plain `for`.

Results of the Message Batches API are read differently. The call `client.messages.batches.results(id)` has to be awaited first, and the value it resolves to is an async iterable, which hands over one result at a time through `for await`. The keyword therefore appears twice in the loop header:

```typescript
for await (const result of await client.messages.batches.results(
  messageBatch.id,
)) {
  console.log(result.custom_id, result.result.type);
}
```

`messageBatch` is the batch object returned by `client.messages.batches.create()`. Inside the loop, each newsletter's summary can be indexed as it arrives, after a check that `result.result.type` is `"succeeded"`.